**Q: For every pending limit increase request in Claude Enterprise, I plan to make a second call to look up the requester's cap and spend. Can I avoid that?**

Yes, the second call is unnecessary. Each pending request from the Spend Limits API carries the requester's `actor.user_id` and a live `spend_summary`, which holds their current effective `amount` (the cap) and `period_to_date_spend`. That is enough to decide on the request directly.

With the Python SDK:

```python
import anthropic

client = anthropic.Anthropic()

increase_requests = client.beta.organization.spend_limits.increase_requests.list(
    status=["pending"], limit=100
)

for increase_request in increase_requests:
    print(f"{increase_request.id}: {increase_request.status}")
```

The call requires an Enterprise Admin API key with the `read:spend_limits` scope. Amounts are decimal strings in minor units, such as cents.